The `display` field is an extended thinking setting on the Claude API, launched on March 16, 2026, that lets a developer omit thinking content from responses for faster streaming. It sits inside `thinking`:

```
thinking.display: "omitted"
```

With this value, thinking blocks still come back, but their `thinking` field is empty. The `signature` is preserved for multi-turn continuity. Billing is unchanged by the setting.